**Sessions compact around 200K tokens though the model accepts more**

*Our LLM gateway exposes a model under a routing alias. In Claude Desktop on third-party (3P), sessions start summarizing near 200K tokens, but the model behind the alias takes more. How do I fix that?*

That summarizing is compaction, the way a session shortens a long conversation. When the model ID is a routing alias, or any other ID that sessions don't recognize, declare a larger window for it, provided the model really accepts more. Then have the user relaunch Claude Desktop and start a new session. If you have already set `supports1m` or marked the model and sessions still compact near 200K tokens, check that your gateway accepts the header value.